A request for a status update, answered with a link to a Claude conversation: this is what one healthcare technology executive said he received whenever he checked in with a team working on patients' access to care. In his view, Claude was working there as a member of the team and not only as an assistant. The executive was Seth Hain of Epic, the company behind MyChart, where he is SVP of R&D, speaking with Anthropic's Jonathan Dahlberg.